**Q: We've got a list of repos that @Claude clones automatically at the workspace level. I figured that if I add one more repo on a channel, that channel would get the workspace repos plus the new one. Is that how it works?**

No, that setting does not merge. Default source repos, set on an agent scope in @Claude's configuration, determine which GitHub repos are auto-cloned into new sessions, and they resolve as first-non-empty along the chain. As soon as the channel's agent scope sets any value, it replaces the parent's list entirely, so your channel would auto-clone only the one repo you added. To get the workspace repos as well, the channel's list has to name them too. Leaving the channel's list empty makes it inherit the parent's list.